A developer runs a help chat for a home appliance retailer. Most messages ask about opening hours, but a few describe a dishwasher fault with several possible causes. She has started writing a keyword sorter that guesses which messages deserve slow, careful reasoning and which deserve a quick reply.

Adaptive thinking on Claude Platform moves that decision into the model. For each request, Claude determines whether to reason before answering and for how long. She sets no token budget for the thinking. The fault report gets the reasoning that it needs, and the opening-hours question stays fast.

In the Messages API she adds one parameter to every call:

```python
thinking={"type": "adaptive"}
```

The feature suits traffic like hers, where hard and routine requests arrive together. It also suits agent work, where the need for reasoning changes from one step to the next.